**I thought `claude agents` skips the workspace trust check that plain `claude` shows. Is that still so? And while I'm asking, how do photos from the Claude app reach a session?**

That no longer holds. Claude Code 2.1.225 added a workspace trust prompt to `claude agents` for untrusted directories, so it now matches the behavior of `claude`.

Photo handling changed in the same release. When you attach a photo from the Claude app through Remote Control, it is shown to Claude directly. Earlier versions had Claude read the photo from disk with a separate tool call, and that extra step is gone.